An agent loop written in Rust reads the tool calls from each Claude API reply and appends the reply to the conversation. With server-side refusal fallbacks (a beta feature) enabled, a reply may start with thinking and tool calls from a model that then refused. The loop deletes those entries, meaning the ones ahead of the block where `block.kind() == "fallback"`, from `message.content`, and leaves that `fallback` block in place. Only then does it call the beta Rust SDK's `tool_uses()` or `add_message()`.